# Memo to a new teammate: how we sequence speed experiments on the Claude API

You will soon be asked to make one of our Claude features faster, so here is the sequence we follow. It applies whenever the request and the workload's profile set no other priority. We call each changeable thing a lever, and we group levers by what they put at risk.

Begin with request and display settings: caching, streaming and thinking display. They are meant to cut the wait, or the visible share of it, with no effect on what the model can do.

Move next to loop and output changes, which cover input tokens, the agent loop and output tokens. These carry more risk, since the model now sees or writes something different.

Leave the tradeoffs for the end. There are five: fast mode, effort, model choice, turning thinking off, and limits on the longest task. Each one obtains seconds by paying in dollars, in capability or in answers.

One habit to avoid is running the eval (our test of quality and timing on real tasks) only for the later groups. All three groups get it, the first included, despite its intent of leaving capability untouched.

Someone will also ask you how many seconds a lever is worth before you have tried it. You can state which way it should push the wait, but the size has to be measured, because it shifts with the model, the workload, traffic load, the hour of the day and the network. If broad advice on a feature points one way and a particular method points another, say so openly and let the eval result choose between them.